Priya maintains an internal status board for her company's platform team. A colleague asked her to add a panel showing the review-related announcements that she currently fetches with a hand-written HTTP request, and she wants to drop that request code because the rest of the board already uses the Anthropic Python SDK.

The SDK covers this call in its beta namespace, under compliance review notices. With `client` as her SDK client and `params` as the request's keyword arguments, she writes:

```python
notices = client.beta.compliance.review.notices.list(**params)
```

The method sends GET /v1/compliance/review/notices and returns `SyncPageCursor[BetaComplianceReviewNotice]`, a page whose entries are `BetaComplianceReviewNotice` objects. Priya should design the panel around listing, because `list` is the only method on the notices resource. There is no `retrieve` for looking up a single notice and no method for changing one.